**Q: Several of our apps call the Claude API. How do we see what each one costs?**

Use Workspaces in the Claude Console, which offers controls to organizations and developers building on the Claude Platform. Workspaces separate API usage by product, team, or environment, with a separate line in your cost and usage reporting. Giving each application its own Workspace therefore lets you read its spend apart from the others, and the same approach works if you would rather divide usage by team or by environment. Anthropic described this in its August 2026 guide to cost visibility and control in Claude and points developers to docs.claude.com for the Workspaces documentation.